An insurance-quote chatbot team's script fails when it registers a Google Cloud Storage bucket through Anthropic's Admin API. The log says only "request failed," so the developer keeps editing the bucket name and retrying.

Registration for customer-owned storage, part of Enterprise Frontier Safeguards (beta), reports its cause in `error.details.error_code`. Three codes concern the organization's access instead of the values sent:

| Code | Cause |
| --- | --- |
| `provider_not_allowed` | The organization can't use Google Cloud Storage for customer-owned storage. Contact the Anthropic account team. |
| `grant_required` | Anthropic's approval for the organization to use customer-owned storage is missing. |
| `organization_not_eligible` | Anthropic doesn't offer the feature to this organization. |

With `organization_not_eligible`, read the `message`: it gives the reason or asks you to contact the Anthropic account team. The developer should log both the code and the message.